**We never set `disableCommandPluginSources`, yet command-sourced plugins won't install in Claude Code. We do restrict hooks. Are those related? And would `disableAllHooks` in our Agent SDK app have the same effect?**

They are related. The `command` plugin source installs a plugin by running a marketplace-declared command on the user's machine. When the managed-only key `disableCommandPluginSources` (Claude Code v2.1.229 or later) is unset, Claude Code follows `allowManagedHooksOnly`. An organization that restricts hook execution to managed settings therefore gets command sources disabled too. To allow command-sourced plugins explicitly, set `"disableCommandPluginSources": false` in managed settings.

The Agent SDK case is different. An application that passes `disableAllHooks: true` in the Agent SDK's `managedSettings` option doesn't by itself disable command sources.